A game developer named Tomasz set Claude Code to keep splitting a huge rendering file into smaller modules until each was under a size budget. Halfway through he changes his mind about the layout and wants the automatic turns to end, but he can't remember the exact word for switching them off.

Several words work. The `/goal` command in Claude Code sets a completion condition that Claude keeps working toward, and `/goal clear` removes it. The command accepts `stop`, `off`, `reset`, `none`, and `cancel` as aliases for `clear`, so any of these does the same job:

```text
/goal stop
/goal off
/goal cancel
```

There is also an indirect route. Running `/clear` to start a new conversation removes any active goal too, which Tomasz should keep in mind on days when he wants the goal to stay.